`scripts/model_utils.py` is a Python file in the scvi-tools skill, part of Anthropic's bio-research plugin in the GitHub repository anthropics/knowledge-work-plugins. The skill gives guidance for deep learning analysis of single-cell data, and this file supplies importable functions for custom workflows. It provides seven functions:

```
prepare_adata()
train_scvi()
evaluate_integration()
get_marker_genes()
save_results()
auto_select_model()
quick_clustering()
```